Someone who wants Claude to search USPTO trademark records live, screen for conflicting marks, or research office actions and matters before the Trademark Trial and Appeal Board (TTAB) can find a plugin for that work in the Claude marketplace. The plugin is called GleanMark. Its marketplace page groups what it offers under trademark search, conflict screening, and TTAB and office-action research.